The investor-tearsheet skill in the Juniper Square plugin for Claude preps a GP (general partner) for a meeting with an LP (limited partner) or a prospect. It produces a one-page, source-attributed tearsheet, built from Juniper Square data plus the organization's public footprint. The finished tearsheet is published as a Claude artifact.